An overnight job written by a backend developer marks devices as removed when Claude stops trusting them. It ran for weeks, then crashed on a record that had no device identifier at all.

That record was valid. In Anthropic's Compliance API, `GET /v1/compliance/activities` returns a `trusted_device_revoked` activity when a trusted device (one that can confirm a user's identity for sensitive actions) is removed from an account, and the activity comes in two forms.

When a single device was removed, `trusted_device_id` is set to a value such as "tdev_..." and `revoked_count` is absent. When a security action removed all of the user's trusted devices at once, `revoked_count` holds the number of devices removed and `trusted_device_id` is absent. Both fields are optional and nullable. The job should check which one has a value and handle each case on its own path.